Explicitly turning off content capture for an organization's Cowork OpenTelemetry export is represented in the Claude Compliance API by an empty list:

```json
{
  "type": "org_cowork_otlp_settings_updated",
  "new_otlp_content_capture": []
}
```

A null in that position would instead indicate settings that are not set or that the update left unmodified. Otherwise the value is a sorted array of category names, held in `previous_otlp_content_capture` for the state before the change and `new_otlp_content_capture` for the state after it.